**Thumbprint lookup as an IdP requirement**

An identity provider has to be able to locate a registered certificate by its thumbprint before it can accept certificate authentication from the Claude apps gateway. The gateway's JWT carries `x5t` and `x5t#S256` headers and does not identify the certificate by `kid`. That JWT is short-lived, uses RS256, is signed with the certificate's private key, and is presented at the token endpoint in place of a secret, both at developer sign-in and at every session refresh. This behavior comes from `token_endpoint_auth_method: private_key_jwt` in `gateway.yaml`, available from Claude Code v2.1.284 on the gateway server.